Out of habit, a backend engineer gives every service three replicas and rolling updates. He applies that template to the process that hands agent sessions their sandbox pods, and its preflight checks fail.

`cma-dispatcher` runs once per CMA environment per Kubernetes namespace, and its preflight requires the dispatcher Deployment to have `replicas: 1` and strategy `Recreate`. He must change both values.

Two more checks cover the dispatcher's access. The `work/stats` call has to succeed with the environment key, the credential used to poll the work queue. The dispatcher's ServiceAccount has to be allowed each RBAC verb it needs, which is tested with SubjectAccessReviews. On the claim path (`-claim-mode sandbox_claim`) the ServiceAccount must also be able to create TokenReviews, since they verify the pods' tokens. The direct path (`-claim-mode direct`) drops the TokenReview requirement.